**Getting a bot's own media into a Zoom Video SDK session on Linux**

A bot joining a Zoom Video SDK session sometimes needs to supply media of its own, either by playing back a clip recorded earlier or by producing audio or video in code. For both needs, the partner-built Zoom plugin for Claude, published in Anthropic's `knowledge-work-plugins` repository, points Linux developers to a pattern called virtual audio/video injection. The guidance appears in the plugin's Video SDK Linux example file `virtual-audio-video.md`, which says to use the pattern "when your bot needs to inject generated or prerecorded media into the session."